A Developer or Admin comparing a Claude Managed Agents session's accumulated cost with its budget will find that chart, plus details and metadata, on the **Session** tab of the Inspector side panel in the Console session viewer. For per-event JSON in the order the server has it, the **Events** tab is the one to open. Messages that streamed in while the page was open can be examined there in the **Deltas** view.